The ordering helper for a chain of neighborhood bakeries opens every request with the same 2,500 tokens of menu and pickup rules. It runs on Claude Haiku 4.5, and that repeated text is never billed as a reuse.

Prompt caching on Claude Platform lets repeated prompt content be billed as a cache read, but only when the prompt reaches the model's minimum cacheable length. The minimum is 4,096 tokens for Claude Haiku 4.5 and 512 tokens for Claude Haiku 5.5. A 2,500-token prompt is under the first and over the second.

Anthropic saw this pattern in its Claude Managed Agents test on October 7, 2026: Claude Haiku 4.5 did not cache 80% of its requests, and each of those had about 4,100 tokens or fewer. The bakery's developer should compare prompt size with the model's minimum, then test Claude Haiku 5.5 on real orders before switching.